**Long sessions and large skill collections**

During an all-day soak test in the MCP Inspector, QA analyst Ingrid finds that her server's Network log holds no more than 1,000 requests. The same server offers about 400 skills, more than a verification run reads.

Both limits are set in the server's Inspector catalog entry. `maxFetchRequests` is the number of HTTP requests kept in that server's Network log. It defaults to `1000`, and `0` means unlimited. `skillCatalogMaxSkills` (default `256`) is the most skills read in one skills verification run, and `skillCatalogMaxBytes` (default `67108864`, or 64 MiB) is the most bytes read across all skills in that run.

```json
{
  "type": "http",
  "url": "https://api.example.com/mcp",
  "maxFetchRequests": 0,
  "skillCatalogMaxSkills": 500,
  "skillCatalogMaxBytes": 134217728
}
```

The two skill limits must be positive integers, so `0` is not a way to lift them.